To get a big context into the Claude API's prompt cache before the question exists, ask for only a single output token. The request carries the context block with explicit caching turned on through `cache_control` of type `ephemeral`, and it goes out during the user's typing. Once the question is submitted, the follow-up call finds the context already cached. This one-token warm-up is the mechanism of speculative prompt caching. A Python helper modeled on the Claude Cookbook's, taking an `AsyncAnthropic` client and messages that include the marked block:

```python
import copy
from anthropic import AsyncAnthropic

MODEL = "claude-sonnet-5-5"
DEFAULT_CLIENT_ARGS = {
    "system": "You are an expert systems programmer helping analyze database internals.",
    "max_tokens": 4096,
}

async def sample_one_token(client: AsyncAnthropic, messages: list):
    args = copy.deepcopy(DEFAULT_CLIENT_ARGS)
    args["max_tokens"] = 1
    await client.messages.create(messages=messages, model=MODEL, **args)
```